Exit code 137 from a container, `OOMKilled` in a Kubernetes pod's events, and heap-exhausted errors in the application's logs are the three indicators of an out-of-memory kill according to a sample runbook from Anthropic. Each one turns up in a different place: the container's exit code, the pod events and the application logs. The list comes from "Runbook: OOMKilled / OutOfMemoryError", the file `oom.md` stored under `managed_agents/example_data/sre/runbooks/` in the claude-cookbooks GitHub repository as example data for Claude Managed Agents.